Kofi, an office manager, put "Always ask" on the calendar tool that reads his appointments, expecting a prompt whenever Claude looked at his schedule. Then Claude mentioned an upcoming meeting without any prompt, having found the details through a different tool.

In Claude chat and Claude Cowork, the "Always ask" connector permission covers only the single tool it was set on, not the underlying information. Claude may reach the same details through another tool in the same connector, or through a separate connector, and it won't ask about those.

The fix is to look for other tools that can reach that information and set each one to "Always ask" as well, where they offer the option. Kofi does this under Customize > Connectors, on each connector's Permissions tab. The setting is rolling out gradually on paid plans.